Every quarter, Dana in accounts payable asks an engineer to dig out the company's Claude API bills and forward them. The engineer is on holiday, and she wants to fetch them herself.

The Console offers invoices directly to users who hold the Admin or Billing role, so Dana needs one of those two roles. The steps are:

1. Log in to the Console with an Admin or Billing role.
2. Find the Invoice history section.
3. Click "Download" to save the invoice directly, or click "View" to open it in a new Stripe tab and download it from there.

Both buttons lead to a saved copy. "Download" is the quicker path when she just needs the file, and "View" lets her look at the invoice in Stripe first.